Two kinds of repetition can be handed to Claude when working with template designs. One is producing personalized variations in bulk, such as a certificate for each entry in a list of names, which is done by batch rendering. The other is adapting a single design to every social format, which takes just one call. Both come with the Orshot connector, and Orshot's name for the resizing feature is Smart Resize.